**Exceptions to Claude Code's outside-directory blocks**

`permissions.blockReadsOutsideWorkingDirectories` and `permissions.blockWritesOutsideWorkingDirectories` (the latter in v2.1.314 or later) make Claude Code's file tools refuse reads or writes outside the working directories. While either key is `true`, a single outside directory can stay reachable if you add it as a working directory. Use `--add-dir <path>` at startup, `/add-dir` during the session, or `additionalDirectories` in a settings file.